**Q: We're about to move Claude Desktop from Amazon Bedrock to Claude Enterprise. Will old conversations that nobody has touched in months come along?**

Only if they still exist when each user migrates. If your configuration sets `chatSessionRetentionDays`, `taskSessionRetentionDays`, or `codeSessionRetentionDays`, Claude Desktop deletes chats and sessions that have gone unused for that many days, and anything deleted can't migrate to Claude Enterprise.

To preserve idle work, set all three keys to `3650`, and do it before you update Claude Desktop. When your settings come from a bootstrap server or a Claude apps gateway, make the change there. One naming catch applies: the earlier name of `taskSessionRetentionDays` is `coworkSessionRetentionDays`, and that earlier name is the one to use on a Claude apps gateway.